`maintenance_wo` is a string column required on the `maintenance_work_orders` tab of the consolidated dataset in the claude-for-manufacturing plugin, and the contract says it is never named `work_order`. Listed with it among the join-key columns is `part_revision`, a string-or-null column marked "Degrades". When rung 5 of the normalization ladder strips the revision, `part_revision` is where that revision is preserved.